**Comparing Toffu's tools by what they can do to an ad account**

The Toffu plugin connects Claude to a company's ad accounts. Its tools differ in whether they read data, prepare a change or carry one out.

| Kind of tool | Names | Effect on the ad account |
|---|---|---|
| Read-only | `get_account_context`, `query_campaign_performance`, `list_entities`, `list_campaigns`, `list_ad_sets`, `list_ads`, `api_request`, `creative_report`, `account_health`, `get_task_result` | None |
| Hand-off to the Toffu agent | `send_message` | None; proposed changes return as drafts |
| Proposal | `propose_change`, `propose_create_campaign`, `propose_update_ad_set`, `propose_write` and other `propose_*` tools | None; the change is stored and a preview is returned |
| Apply | `apply_change`, `apply_write` | One stored proposal is run |

Two tools have names that could suggest more reach than they have. `api_request` is limited to reads, and Toffu refuses writes made through it. `send_message` passes a task to the Toffu agent for analysis, reports and drafts, yet it cannot send messages, publish content, edit Toffu settings or change ad accounts.

A draft from `send_message` and a stored proposal are different stages. The draft is left for the user to take through the `propose_*` tools and `apply_change`. A stored proposal has already produced a preview and waits for an apply call. The client makes that call after the user has been shown the preview, so the call acts as the confirmation. Toffu's server does not run anything it was not asked to apply.